Fee awards, Rule 11 sanctions, declaratory-judgment actions and enhanced damages are what a company risks by acting on an unreviewed triage, according to the warning in an Anthropic memo template. Consistent with that warning, the memo's conclusion line reads "*This skill does not conclude.* Attorney judgment required before acting." In place of a verdict, it tabulates every factor with a flag note and marks it as cutting toward the senior party, toward the accused, or mixed. The template belongs to infringement-triage, a skill of the ip-legal plugin in the claude-for-legal repository.